For a chess-coaching bot, one streamed request is not enough: Claude Opus 5.6 calls an analysis tool, reads the result and often calls it again. The developer is not using the SDK's tool runner, yet wants every token shown live.

That is the case for a manual streaming tool loop in the Claude API's Python SDK. Each pass of `while True:` opens a stream, iterates its events, takes the assembled message and branches on `stop_reason`:

```python
while True:
    with client.messages.stream(
        model="claude-opus-5-6", max_tokens=64000, tools=tools, messages=messages
    ) as stream:
        for event in stream:
            if event.type == "text":
                print(event.text, end="", flush=True)
        response = stream.get_final_message()

    # branch on response.stop_reason; for a tool turn, build tool_results
    ...
    messages.append({"role": "assistant", "content": response.content})
    messages.append({"role": "user", "content": tool_results})
```

After a tool turn, two entries join `messages` in order: first the assistant's `response.content`, then a user message carrying the tool results.